After moving its weekly article-summary job into background processing, a history magazine's tool started failing validation. The requests were copied from the interactive editor, where they include the `fallbacks` parameter for server-side fallback.

The cause is that parameter. The Message Batches API, which processes large volumes of Messages requests asynchronously, accepts almost any Messages API request, but `fallbacks` is among the small number of parameters that it does not support. Server-side fallback doesn't apply to batches, and including `fallbacks` in a batch request returns a validation error.

The developer should strip `fallbacks` from every request before adding it to the batch. Requests that are refused in a batch cannot rely on server-side fallback, so they need to be retried instead, following Anthropic's guidance on retrying refused batch requests.